**Q: We keep one Managed Agents session alive all week on Anthropic's first-party platform. A long MCP Task in it never delivered its result, and the session went idle with an error. What should we change?**

Start long MCP Tasks in a new session. An MCP Task is a long-running MCP call in a Claude Managed Agents session with async tools (beta, header `managed-agents-2026-04-01`). If the session requires reauthentication before the task ends, the session goes idle with an error, and the script doesn't get the result.

On first-party Claude Managed Agents, that requirement can arise once a session is several days old, which matches your week-long session. A fresh session keeps a long task away from that age.